**Guide: Finding the Relevant Customer Example on Anthropic's Life Sciences Page**

Anthropic's Claude for Life Science Teams page quotes many customers. A reader can start with the one whose work is closest to their own. All of the statements below are the customers' claims.

**For a team that runs laboratory research,** Genentech is the closest case. Genentech said it is bringing Anthropic's frontier reasoning models into its lab workflows and building infrastructure for autonomous, closed-loop discovery, so its scientists can design, execute and iterate faster. It also credited Claude with helping it reshape day-to-day research and lay the foundation for the autonomous labs of the future.

**For a computational biology group,** one testimonial names a specific model. That customer recommended Opus 4.5 as a great choice for the field and called it "excellent at coding, reasoning about biology, and understanding scientific figures."

**For a team that serves healthcare professionals,** AbbVie's account applies. Claude powers AbbVie's Intelligent Medical Insights and anchors an agentic AI ecosystem behind a rapidly growing set of use cases. AbbVie said it is exploring how Claude Enterprise could scale that foundation across the whole company.

**For an organization interested in industry applications,** Veeva describes Veeva AI as industry-specific agentic AI for life sciences. It combines Anthropic's Claude with Veeva's applications, data and domain expertise.

**For a diagnostics developer,** the example is Cepheid, a Danaher company, whose assay development team uses Claude on regulatory documentation for diagnostics in development. Cepheid's testimonial also said that, for the Ebola outbreak current at the time, it was relying on its Xpert Hemorrhagic Fever test. That test detects the Ebola Bundibugyo strain.